Daily AI use by every team member, training so staff get the most out of AI, and clear goals for AI adoption are three commitments Quantium made on top of building AI into its products and solutions. Together they serve the aim of placing AI at the center of all the company's work. Quantium, an analytics and AI consultancy that adopted Claude, launched this company-wide commitment under the name "ALL IN on AI."